An Enterprise organization keeps its existing Claude Code setup until someone deliberately changes modes, and the change can be undone later by switching back. The people who make that move are those holding the Owner or Primary Owner role. What they turn on is group-based configurations, which replace one organization-wide set of server-managed settings with separate settings for each group.